**Requirements spec: a prompt cache keep-alive sender for Claude Fable 5.1 and Claude Fable 5.2**

**Purpose.** The component holds a 5-minute Claude API prompt cache open between turns by re-reading the cached prefix. Each requirement cites Anthropic's triage measurements.

**R1. Resend the prefix unchanged, every 4 minutes from the previous request's start, with this setting:**

```
max_tokens: 0
```

In the Claude Fable 5.1 runs of August 26, 2026, each such request that got an answer refreshed the cache, and its response reported no output tokens. Runs on August 23 used `max_tokens: 1`, and their session costs on the 20-issue schedules landed within 6%.

**R2. Resend refused requests.** With 45-minute pauses, Claude Fable 5.1 sessions that sent each request once lost some to rate-limit refusals. The reported figure comes from six sessions that tried again inside two seconds.

**R3. Handle timeouts.** The Claude Fable 5.2 test client stopped waiting after 30 seconds and never retried, and it lost requests that way during 45-minute pauses.

**R4. Price reads and rewrites per model.** At launch, Claude Fable 5.1 charged $0.25 USD per million tokens for a cache read (0.025x its $10 input price), $12.50 for a 5-minute write, $20 for a 1-hour write, and $50 for output. Claude Fable 5.2 lists $0.20, $10, $16, and $40 for the same items, with input at $8. Its default effort on the Messages API is `high`.

**R5. Allow a switch to the 1-hour cache.** On Claude Fable 5.1, cheap reads kept keep-alive below the 1-hour write premium on the shorter schedules. With 45-minute pauses, the keep-alive requests cost more than the premium.